**`stop_details.category` in Claude Fable 5.2 refusals**

`stop_details.category` gives the category of a refusal, and code should read it whenever a Messages API response from Claude Fable 5.2 has `stop_reason: "refusal"`. Handling that stop reason is part of migrating from Claude Fable 5. Developers can also consider the following option, which is in beta on the Claude API and on Claude Models on Google Cloud (Anthropic managed):

```text
fallbacks: "default"
```